Severity tiers classify the causes of preserved-thinking breaks on the Claude API, where an edit to earlier conversation content invalidates later `thinking` blocks on models such as Claude Fable 5.1. There are five: tier 0 (fine, not an edit), tier 1 (accidental), tier 2 (fixable), tier 3 (recurring) and tier 4 (stop). Tiers 0-2 are one-time fixes: once applied, the harness stops breaking. Tiers 3-4 keep costing, since they recur on every conversation that reaches them, and for that reason they are the ones to measure before deciding.